**I'm reviewing MCP Events for our platform team. I assumed the protocol would define one consistency level for all event sources. Where is it?**

There isn't one, and that is deliberate. SEP-3415, the Final proposal for the MCP Events extension (created 2026-10-05), defines no unified consistency model at the MCP layer. Events come from upstream systems such as Gmail, Slack and PagerDuty, and each has its own consistency model. A single model covering backends that different would end up either too weak to be useful or too strong to implement. The stronger guarantees are left to individual servers: a server that needs them can implement them itself.